**Worked example: reading a chat and a remote session with the Compliance API**

Suppose a caller of Anthropic's Compliance API holds two identifiers, a `claude_chat_id` and a `claude_remote_session_id`, and wants the conversation behind each. Both are read through a `/messages` path, but the responses differ.

**Step 1: the chat.**

```
GET /v1/compliance/apps/chats/{claude_chat_id}/messages
```

The response holds that chat's message history and its file metadata.

**Step 2: the remote session.**

```
GET /v1/compliance/apps/sessions/remote/{claude_remote_session_id}/messages
```

A remote session is a Cowork session that runs in an Anthropic-managed cloud environment. Its transcript holds the user's prompts, the assistant's responses, and the tool calls with their results. The caller finds no thinking blocks and no images, because the endpoint includes neither.

**Step 3: interpreting an empty block.** Suppose one user message in the remote transcript has a `text` block that is empty and marked `added_as_context: true`. That is how the API returns a withheld note: text for the assistant that Claude's apps added to the user's message without showing it to the user. Only some such notes are withheld, and other added text appears in full.

**Step 4: the nearby delete call.** Removing `/messages` from the chat path and changing the method gives a very different operation.

```
DELETE /v1/compliance/apps/chats/{claude_chat_id}
```

This call permanently deletes the chat along with every associated message and file, which includes the history read in step 1. It is destructive and cannot be undone.